Reordering stock at a hardware-store chain means clicking through a supplier's web portal and, for one vendor, an old program installed on a back-office PC. A developer wants Claude to handle both. The chain runs Claude Enterprise with customer-managed encryption keys (CMEK), its own key for Claude data.

The portal suits Claude in Chrome, which lets Claude use a member's browser and is encrypted with the chain's key. Its setting is reached from the Claude in Chrome item under **Organization settings** in claude.ai (claude.ai/admin-settings/browser-extension).

The installed program is another matter. Computer access lets Claude use a member's computer in cloud runs of scheduled tasks and in chats on the web or in the mobile apps. Under CMEK it's off, and the setting can't be turned on. That setting doesn't govern chats in Claude Desktop on that computer.